**Setting up and reviewing federation rules in the Claude API**

A new federation rule is added in the Claude API with this beta request:

```
POST /v1/organizations/federation_rules
```

Seeing the rules that exist takes the matching read request:

```
GET /v1/organizations/federation_rules
```

Neither call works with an Admin API key, so the caller needs an OAuth access token whose scope is `org:admin`. The Claude API beta reference titles the first call Create Federation Rule and the second List Federation Rules.